**How the `/hiring-review` Skill Ends a Review**

The employment-legal plugin in Anthropic's claude-for-legal GitHub repository includes a skill called `/hiring-review`, a set of instructions that Claude follows to check an offer letter and any restrictive covenants against the jurisdiction where the employee will work. The skill's role is limited. It reviews an offer letter but does not draft one, and it checks the paperwork but does not decide whether the candidate should be hired.

The way the review closes fits that limit. Claude is told to finish every review with a next-steps decision tree, a short set of options for what to do after reading the review. The tree's format is defined in the `## Outputs` section of the plugin's configuration file, stored at `~/.claude/plugins/config/claude-for-legal/employment-legal/CLAUDE.md`. The skill states the division of labor in one line: "The tree is the output; the lawyer picks."

Five branches make up the default tree:

1. Draft the X
2. Escalate
3. Get more facts
4. Watch and wait
5. Something else

The skill describes these five as "a starting point, not a lock-in." Claude is instructed to customize the options to what the particular review just produced, so the branches offered at the end should reflect the actual findings on jurisdiction, classification, covenants and letter content rather than repeating the default list unchanged. Choosing among the branches is left to the lawyer, just as the hire decision itself sits outside what the skill does.